Luis maintains two repositories of Claude plugins for an engineering consultancy, one on `github.com` and one on the company's own GitLab server. Both install automatically, both use a credential, and neither names a fixed commit. He asks what happens if someone opens either repository to all readers.

Claude Desktop on 3P handles the two differently. On public code hosts such as `github.com`, it checks at each fetch that an unpinned marketplace repository with a credential is private before it installs plugins automatically. Anthropic's marketplaces that need no pin skip this check. On any other host, including a company's own GitLab or GitHub Enterprise server, Claude Desktop doesn't check, so the plugins install and update even if anyone can read the repository.

To control the version in either place, Luis can add a pin by setting `ref` to a full commit SHA.